Client SDKs for the MCP Registry API are in the scope of the MCP Registry Working Group. These are client libraries, either generated or maintained by hand, meant to make it easy for Model Context Protocol (MCP) clients and sub-registries to integrate with the registry API. In the group's charter as last updated on 2026-07-30, the work item for client SDK generation and publication had the status Ideating and a target of Q3 2026.